"Localhost inside a container means that container," objects a developer at an aquarium, reading the compose file for a feeding-schedule assistant. She is ready to swap the address for a service name, convinced that it's a typo.

The address is correct in the reference stack for MCP tunnels on Claude Platform (research preview). The `cloudflared` service shares the network namespace of the `mcp-proxy` service, so `localhost:8080` reaches the proxy:

```yaml
cloudflared:
  command: tunnel --no-autoupdate run --url http://localhost:8080
  environment:
    - TUNNEL_TOKEN
  network_mode: "service:mcp-proxy"
```

The `network_mode` line is what makes the URL work, so she keeps the two together. `TUNNEL_TOKEN` is listed without a value and comes from the environment. With programmatic access, where the setup component has saved the token under `data/`, she supplies it like this:

```bash
export TUNNEL_TOKEN=$(sudo cat data/tunnel-token)
docker compose up -d
```